The Cyber Verification Program needs one more action after you link an AWS account or a Google Cloud project in Anthropic's Verification Portal, the site where organizations link their cloud accounts. Once the account's status is **Linked**, you turn on program access for that linked account. This follow-up is separate from granting verification access in your cloud and clicking **Verify**.